Some expertise should be part of an agent itself, while other guidance belongs to one particular codebase. Claude Managed Agents (beta) supports both, and using one does not rule out the other. Codebase guidance is loaded when a session mounts a `github_repository` resource whose root has `.claude/skills`; these are repository skills, and self-hosted sandboxes cannot load them. Expertise fixed in the agent definition goes in the `skills` array of `client.beta.agents.create()`, and entries there are called attached skills.